**Q: How did Optiver set up its first trial of agents building an exchange connection? Models, inputs, checks?**

Optiver ran the pilot in May on a single exchange connection, according to Anthropic's case study on the trading firm. It used Claude Code with Claude Opus 4.6 and then Opus 4.7, running inside a Python framework that Optiver had written itself.

The agents were given the exchange's protocol specification and tools to build the component. Their output was checked against captured message traffic and against non-production tests. Engineers then reviewed it before it went to exchange certification.